**Progress updates with async tools on the Claude Messages API**

Async tools let an application answer a slow custom tool call right away with a `tool_result` block whose `status` is `"running"`, then deliver the outcome later in another `tool_result` for the same call. That second block is called a late result. The feature needs no beta header of its own.

A late result does not have to be final. It can be a running result too, and that is how an application reports progress while the work goes on. The block reuses the `tool_use_id` of the original call and keeps `status` at `"running"`:

```json
{
  "type": "tool_result",
  "tool_use_id": "toolu_01",
  "content": "Job 12: 120 of 228 tests done so far. FAILED test_login",
  "status": "running"
}
```

The `content` should tell Claude that the work has not finished yet. It should also carry only output that Claude has not received before, with the job ID as the one thing that may repeat.

Updates are not free. Every one of them costs a request and a response from Claude. An application should therefore gather whatever output arrives between two requests and put it in a single block.

Sometimes the last piece of output goes out in a running result, before the application knows that the job is over. The call still needs a final result, and that result should have brief `content` such as `Job 12 has finished.` A `completed` result without `content` is accepted by the API, but Claude might respond by calling `wait`, the declared tool it uses to pause for results, in the expectation of more output.